**How to control Ultracode and the effort slider in Claude Code 2.1.284**

In Claude Code, Anthropic's agentic coding tool, the `/effort` command opens a slider that sets the effort level. Version 2.1.284 separated Ultracode from that level and made it a toggle of its own. Ultracode stopped forcing xhigh effort, and it stays on at any effort level.

**Step 1: Switch Ultracode from `/effort`.** Open `/effort` and press Tab, or use the command form `/effort ultracode [on|off]`:

```
/effort ultracode on
/effort ultracode off
```

**Step 2: Rebind the slider's keys if you want different ones.** The release added three keybinding actions, listed in the changelog as `effortSlider:decreaseEffort`, `increaseEffort` and `toggleUltracode`. They let you rebind the slider's arrow and Tab keys in `keybindings.json`.

**Step 3: Find the same control in VS Code.** Look under the Effort slider for an Ultracode on/off switch, which replaced the Ultracode stop that the slider used to have. The model pill shows "· Ultracode" at any effort level.

**Step 4: Review two other VS Code settings from the same release.** Turn on "Claude Code: Show Message Timestamps" to see a time above each prompt and response, with a date line where the day changes. The setting is off by default. If you set `CLAUDE_CONFIG_DIR` in `claudeCode.environmentVariables`, give it an absolute path, because from 2.1.284 it applies only in that form.